The short version of the Operations page in Anthropic's Claude for Manufacturing plugin, set out in `short-page.md`, has data files of its own that the script `render_short.py` reads. Because the full Operations page can be built without them, the morning-plant-pulse skill instructs Claude to leave their contents out of the reply and to let the script consume them. The compute engine `pulse_compute.py` writes these two files as `periods.json` and `figures-short-page.csv`.